`--plugin-dir` changed behavior in Claude Code 2.1.74. From that release, a local dev copy of a plugin loaded with the flag overrides an installed marketplace plugin that has the same name. One exception applies: if the plugin is force-enabled by managed settings, the local copy does not override it.

```
--plugin-dir
```